A legal researcher preparing a presentation wants to find lawsuits on one topic and then see the results in visual form. He checks whether the Bloomberg Law plugin for Claude has tools for both steps, and finds two with "search" in their names:

```
BLAW__docket_search
BLAW__docket_visualize_search_results
```

The first is named for the search itself, and the second for visualizing what a search returns. The plugin searches across cases, parties, courts, judges, filings, and keywords, so his topic can be entered as a keyword. The material being searched is Bloomberg Law's collection of federal and state court dockets, which Claude reaches through Bloomberg Law MCP once the plugin is added.